**An import that sets up local servers without prompts**

Bjorn moved a consultancy's staff off the third-party Claude app last quarter and spent hours helping people confirm each local MCP server. A second group is about to move.

Claude Desktop v2.42304.0 (2026-10-15) changed the import from Claude (third-party) where device management turned it on. After the import, Claude adds local MCP servers and starts those that were on. It installs the desktop extensions and uploaded plugins that the organization allows. Where the organization allows skill creation, it uploads skills that grant tools or declare hooks. None of these steps asks the user to confirm, whereas each local MCP server previously waited for confirmation of its command and settings.

Organizations under the HIPAA restriction get none of these steps.